Skills that entered a Claude Enterprise organization library under a looser rule remain there after the rule gets tighter, and they leave only when an Owner removes them, which can't be undone. Heavily used skills therefore need a check against the new standard, with those that fall short taken out. This cleanup follows any move to a stricter value of the Publishing setting, which controls submissions to the library.